**A scaffolded `CLAUDE.md` has no effect as configuration**

Having a case's `scaffold_script` write a `CLAUDE.md`, a `.mcp.json`, or a `.claude/` directory into the workspace won't configure the agent in a Claude Code plugin eval. None of these project files loads from within the workspace, and none loads from the directories above it. These rules come from `claude plugin eval` (v2.1.269 and later), where pointing at other directories through `add_dirs` gives the run permission to read them and nothing more.